**The `/callback` handler after a Zoom PKCE token exchange**

The `/callback` handler in the Zoom plugin's PKCE (Proof Key for Code Exchange) guide, from Anthropic's knowledge-work-plugins repository, has one path for success and one for failure. When the exchange succeeds, it reads `access_token` and `refresh_token` from the response, saves them, and then removes the stored `code_verifier` (the PKCE secret) from the session. A failed exchange produces HTTP 500 with the message "Token exchange failed".

```javascript
  const { access_token, refresh_token } = response.data;
  await saveTokens({ access_token, refresh_token });
  delete req.session.pkce_verifier;
  res.send('Authorization successful!');
} catch (error) {
  res.status(500).send('Token exchange failed');
}
```